**HTTP 409 after a conditional update or delete of a memory**

An update sent with `precondition`, or a delete sent with `expected_content_sha256`, can be refused by the beta Memories API for Claude Managed Agents memory stores when the memory's current state doesn't satisfy the stated condition. The response then has HTTP status 409 and an error whose `type` is `"memory_precondition_failed_error"`. That error is defined as `BetaManagedAgentsMemoryPreconditionFailedErrorObject`.